**"A yes covers what was shown"**

This rule in the `data-consolidate` skill, part of Anthropic's Claude for Manufacturing plugin, sets how far a user's approval reaches. Each mismatch class, meaning a category of records whose keys failed to match, is presented with its rule, its count and its example rows before anything is applied. "Apply them all" then applies every class already shown with those details in the conversation. A class not yet shown is presented and asked about first. Classes with no automatic fix, namely duplicate keys, orphans and genuine one-sided records, are never applied by any yes.